**Getting timestamps on per-user usage rows**

Without time bucketing, each row of the Claude API's legacy per-user token report aggregates the requested range, with its start and end rounded down to the hour, and the row's two timestamps are null. Setting `bucket_width` to `"1d"`, `"1h"` or `"1m"` splits a user's usage into UTC buckets; the request must then include `ending_at`, and `"1m"` limits the range to 24 hours. The RFC 3339 bucket bounds arrive in the row fields `starting_at` and `ending_at` of Get Per-User Token Usage, available to Claude Enterprise organizations with a `read:analytics` key.